Full outbound access, minus a general safety blocklist, is the widest network reach that a Claude Managed Agents container in Anthropic's infrastructure can have. Under this policy the environment leaves the agent's `web_search` and `web_fetch` tools unlimited as well, so disabling them (`enabled: false`) is advised for jobs that have no use for the web. The setting that produces this behavior, in contrast to the deny-by-default `limited` policy, is `unrestricted`:

```json
{ "networking": { "type": "unrestricted" } }
```